While writing a small function to look up a team group, a junior developer at a hospital-supplies firm wonders what arguments the function signature needs. He has drafted parameters for a name, a filter and an ID.

For the Get RBAC Group endpoint of the Claude API, the ID is the one that matters. The endpoint takes a single path parameter, `rbac_group_id`, a string holding the ID of the RBAC Group to retrieve. The value goes straight into the URL in place of the braces in `/v1/organizations/rbac_groups/{rbac_group_id}`. With the example group, the request line reads:

```
GET /v1/organizations/rbac_groups/rbac_group_012rppKaSVsmTo6NqRDXQXNF
```

His function can therefore accept one string for the group and build the path from it. The firm must be a Claude Enterprise organization, since the RBAC Groups API is offered only to those.